Usage guidelines, in the AI governance framework that Anthropic's Enterprise AI Transformation Guide describes, are an organization's rules on how AI may be applied. They clarify which applications are acceptable and explicitly prohibit problematic ones. The guide gives three examples of uses to prohibit: processing personally identifiable information in public AI models, making employment decisions without human oversight, and generating content that could expose the organization to legal liability.